The head of engineering at a subscription software company keeps hearing customers ask whether AI agents can use his product. Every sprint spent on that plumbing is a sprint taken from features.

Anthropic's Workato case study describes this exact bind for SaaS platforms, companies that sell software as an online service. Building agent connectivity infrastructure diverts engineering resources from core product work, and supporting multiple AI providers requires constant adaptation. Enterprises face a parallel governance problem: they need policy-driven access controls, audit trails and the ability to manage hundreds of agent connections across business units. Projects with real business value end up stuck in pilots. Workato, which connects Claude to business systems, powers SaaS platforms to make their products agent-ready for thousands of customers, according to the case study.